**Organization settings** in claude.ai contains the Data and privacy page (https://claude.ai/admin-settings/data-privacy-controls), where Claude Enterprise customer-managed encryption key (CMEK) setup takes place under **Encryption keys**. Click **Add key**, enter a **Display name**, and select **AWS KMS**. Select the checkbox confirming that you have read the CMEK documentation and click **Continue**. Paste the key ARN into **KMS key ARN** and click **Add**. Adding the key can't be undone, and it turns off or changes some features for every user.